**Q: Rust MCP client, request to Claude. What does the send code look like?**

The Rust client in the Model Context Protocol (MCP) "Build an MCP client" tutorial builds and sends its Messages API request in one chain inside the `request_model` method:

```rust
let response = self
    .http
    .post(format!("{}/v1/messages", base_url.trim_end_matches('/')))
    .header("x-api-key", api_key)
    .header("anthropic-version", ANTHROPIC_VERSION)
    .json(&request)
    .send()
    .await
    .context("Anthropic request failed")?;
```

Here `self.http` is the client's HTTP handle, `base_url` is the API address, `api_key` holds the value of `ANTHROPIC_API_KEY`, and `request` is a `MessagesRequest` with the model, `max_tokens`, messages and tools. The `.json(&request)` step puts that struct in the body as JSON. If sending fails, `.context("Anthropic request failed")?` labels the error with that message and returns it to the caller.